**Q: `pip install` fails inside our self-hosted Claude Managed Agents sandboxes on Kubernetes. They're on `egress.mode: closed`. Bug, or should we switch to `publicInternet`?**

That is expected. The `closed` mode is for agents whose commands need no network, and commands such as `pip install` or `curl` to a website fail in it.

Whether to switch depends on the agent. Choose `publicInternet` when commands need the whole internet, and only for agents that handle neither sensitive data nor untrusted content. In that mode, code in a sandbox can send any data it can read to the public internet.

If commands need only certain hosts, the `gateway` mode allows just the hosts you list. Leaving `closed` has a cost: existing sandboxes stop working, and replacing them deletes their `/workspace` files.